**Q: Cookbook Agent SDK server. Need a health check endpoint. Do I add one myself?**

No, it is already there. In the Claude Cookbook's "Hosting your agent" notebook, `server.py` is the Python HTTP server that wraps the Claude Agent SDK research agent, and it exposes `GET /health`. Point your orchestrator's liveness probe (the periodic check that the container is still alive) at that route. The setting has a different name on each host:

- Docker Compose: `healthcheck:`
- Modal: health checks
- Kubernetes: `livenessProbe`

The container image and HTTP interface are identical on Docker, Modal and Kubernetes, so `/health` is the target on all three.